**How to process a folder of PDFs without stopping at a bad file**

This procedure follows `batch_process_pdfs`, a pypdf function in the advanced reference (REFERENCE.md) of the pdf skill in Anthropic's anthropics/skills repository.

1. Collect the inputs with `glob`, matching `*.pdf` in the input directory.
2. Choose an operation. The default is `'merge'`, and the alternative is `'extract_text'`.
3. Handle each file inside its own `try/except`. Success is logged with `logger.info`. A failure is logged with `logger.error`, and `continue` moves on to the next file.

```python
import os
import glob
from pypdf import PdfReader, PdfWriter
import logging

logging.basicConfig(level=logging.INFO)
logger = logging.getLogger(__name__)

def batch_process_pdfs(input_dir, operation='merge'):
    pdf_files = glob.glob(os.path.join(input_dir, "*.pdf"))

    if operation == 'merge':
        writer = PdfWriter()
        for pdf_file in pdf_files:
            try:
                reader = PdfReader(pdf_file)
                for page in reader.pages:
                    writer.add_page(page)
                logger.info(f"Processed: {pdf_file}")
            except Exception as e:
                logger.error(f"Failed to process {pdf_file}: {e}")
                continue

        with open("batch_merged.pdf", "wb") as output:
            writer.write(output)

    elif operation == 'extract_text':
        for pdf_file in pdf_files:
            try:
                reader = PdfReader(pdf_file)
                text = ""
                for page in reader.pages:
                    text += page.extract_text()

                output_file = pdf_file.replace('.pdf', '.txt')
                with open(output_file, 'w', encoding='utf-8') as f:
                    f.write(text)
                logger.info(f"Extracted text from: {pdf_file}")

            except Exception as e:
                logger.error(f"Failed to extract text from {pdf_file}: {e}")
                continue
```

A merge yields one output, `batch_merged.pdf`, because a single `PdfWriter` receives the pages of every reader. Text extraction yields one UTF-8 file per input, named by swapping `.pdf` for `.txt`.

Check document size before running the text branch. It calls `page.extract_text()`, and the same reference advises against `pypdf.extract_text()` for very large documents. It names `pdftotext` as the fastest choice for plain text and pdfplumber as the tool for tables and structured data.